**Recording a new rule while a Claude Code session is running**

When Claude Code gets something wrong twice, that signals a missing rule in `CLAUDE.md`, the file Claude reads for durable project context, and one added line should address it. The fix does not need to wait until the work is over. A developer who prefers to delegate can ask Claude to "remember" the rule, and Claude adds it to the appropriate file. One who prefers to type it personally can open the file with the `/memory` command.